Qualified financial professionals should review every activity in a month-end close: that is the condition Anthropic's finance plugin attaches to its skill for managing the close. The same warning, marked **Important** directly under the skill's title, says that the help offered covers close management workflows and is not financial advice. The skill carrying it is `close-management`, found at `finance/skills/close-management/SKILL.md` in the anthropics/knowledge-work-plugins GitHub repository.